A consultant inherited a complicated agent from a client's former developer. It carries several skills and is set up to work with other agents. She wants to reduce it to a plain single agent before rebuilding it.

Update Agent in Claude Managed Agents (`POST /v1/agents/{agent_id}`, beta) can remove both parts. The `skills` parameter is cleared by an empty array or null. The `multiagent` parameter, which is the multiagent orchestration configuration, is cleared by null.

```json
{
  "skills": [],
  "multiagent": null
}
```

Both parameters are full replacements. When she adds skills again, each `skills` array that she sends becomes the agent's entire set, so a later update has to repeat the skills worth keeping. A new `multiagent` value likewise replaces the old one wholesale. Omitting either field preserves it.